**Asking for a second pass without repeating the brief**

Imagine a test-writing subagent that delivered its tests several turns ago, and the coordinating agent now wants one more case covered. In Claude Managed Agents (beta), the coordinating agent can message that earlier subagent again, and the subagent still has everything from its previous turns. This works because a subagent's session thread is persistent, remaining available until you archive it. The threads of a dynamic workflow run can't receive such follow-ups.